**Questions and Answers: What Client-Chosen Task IDs Cost an MCP Server (SEP-1686)**

*Which design is being discussed?*
SEP-1686 (Tasks), a Model Context Protocol (MCP) proposal created 2025-10-20, had clients generate task IDs, the identifiers used to query a task's state and results. The document is a historical record of the experimental tasks feature in the `2025-11-25` specification. The draft specification moves tasks out of the core protocol into the `io.modelcontextprotocol/tasks` extension (SEP-2663).

*My workflow engine already issues IDs. Why not return those to the client?*
An ID assigned by the server has to travel back to the client, and a timeout or connection failure can prevent that. The client is then unsure whether the task was created, and it has no safe way to retry without possibly duplicating the task. SEP-1686 rejected server-generated IDs on these grounds.

*What does my server give up in exchange?*
It will generally have to maintain a mapping between the client's IDs and the engine's own identifiers, which the proposal named as the main trade-off. A server in front of AWS Step Functions might receive `"client-abc-123"` and have to remember that it refers to execution ARN `"arn:aws:states:...:exec-xyz"`.

*What does the mapping involve in practice?*
There are three duties. The pairs must live in persistent storage, for which a simple key-value store is typical. Each pair must be maintained for the task's keepAlive duration, the task metadata value that affects how long the result is retained. Requests for task status and for results must be resolved through a lookup.

*Is that a heavy burden?*
The proposal judged it typically minor compared with integrating the workflow system into MCP in the first place. Most such systems already need state management to track execution, so an existing database or key-value store can hold the mapping.